Claude can't reach the new seating-chart server at a concert ticketing company, although the older servers respond normally. The proxy log has one telling line:

```
IP validation failed
```

In a Claude Enterprise MCP tunnel, the proxy connects to MCP servers only at addresses inside an allowed range, and it logs this message for any other address. By default, only the RFC 1918 private ranges are allowed. The seating-chart server sits on an address outside them.

The developer can either place the server on an address in an RFC 1918 range or allow another address range that covers it. One option is closed: the proxy connects to MCP servers over IPv4 only, so the server has to be reachable at an IPv4 address.